**Q: Is there a one-liner to get just the answer string out of a Claude response in Python? Ideally one that doesn't crash when there's no text.**

A: In the Anthropic Python SDK, `response.content` is a sequence of content blocks, each labeled with a `type` such as `"text"` or `"thinking"`. Filter on the type and take the first text block:

```python
import anthropic

client = anthropic.Anthropic()
response = client.messages.create(
    model="claude-opus-5-6",
    max_tokens=16000,
    messages=[{"role": "user", "content": "What is 27 * 453?"}],
)
reply = next((b.text for b in response.content if b.type == "text"), "")
```

The generator passes over blocks of other types, and `next` stops at the first match. Its second argument, `""`, is the fallback, so `reply` becomes an empty string if no text block exists. Only the first text block is returned; loop over `response.content` to read them all.